With SDK tracing, the Anthropic SDK produces OpenTelemetry spans for Claude requests, and no permission is required to use it. The setup happens in code: the developer installs the Anthropic SDK and registers a tracer provider. The other option, API tracing, is stricter. It requires the Admin permission whether it runs by itself or alongside SDK tracing, so a developer who is not an Admin can use SDK tracing but cannot enable API tracing or the combined setup.